**My team is new to agents and someone mentioned an Outtake webinar on claude.com. I gather it can be watched on demand and includes a demo. Correct?**

Yes. "Long Running Agents: How Outtake built a cyber investigator on Claude" is available on demand on claude.com, and it offers a live demo of the Recon Agent, Outtake's cyber investigator built on Claude. It also gives practical takeaways for two audiences: builders creating long-running agents and defenders reimagining security workflows. Speakers come from both companies. Outtake is represented by Alex Dhillon, CEO and Founder, and Jack Hayford, Experimental Engineer. From Anthropic come Jacob Richards of the GTM Team and Justin Young of Applied AI.